**You updated, but the call still isn't a task**

Right after updating the Claude Code VS Code extension or the desktop app, a tool call may fail to become an MCP task (a long job the Model Context Protocol server runs itself). The first session following an update can lack tasks, and opening a second session is the fix. Check the Claude Code version too, since even the newest extension or app release may carry one that's too old. A terminal session covers that gap, and it's also the fallback if nothing else helps. The version to reach is v2.1.331 or later.